**Flagged chats from individual students**

A music-lesson app attaches a user profile to each student's request to Claude. When Anthropic flagged some chats, the developer wanted to fetch them over HTTP, but every read with her access token came back 404.

On Claude Platform, flagged messages listed in a Safety Case are read through the Safety Cases API, a beta part of the Compliance API. An access token can't read a message sent with a user profile. Some Enterprise Admin API keys can, and only in some organizations, so her organization may not have this route.

With such a key, each read must carry that message's user profile ID in the `anthropic-user-profile-id` header. Omitting the ID returns a 404 error, and so does sending another profile's ID. If no key qualifies, Anthropic writes the message's Transcript file to the workspace's Case bucket, if it has one.